An IT administrator at a mid-sized logistics firm has lost track of what Anthropic released recently, and she wants to hear from the people who build the product rather than piece it together herself. Anthropic scheduled a live webinar for this purpose, titled "Claude Rearview Roadmap Review: December 2026," for December 17, 2026, from 1:00 to 2:00 PM PT. In that hour the Anthropic product team was to look back at what had shipped and explain what each change means for an organization's admins and users. That split matches her job, since she both configures Claude and supports the staff who use it. Anthropic listed Steph Soderborg, of Product Strategy & Operations at Anthropic, as the featured speaker.